**What a channel event looks like to you and to Claude**

A line such as `← webhook: build failed on main: https://ci.example.com/run/1234` in the Claude Code terminal is the summary view of a channel event. Claude itself gets the payload wrapped in a tag, `<channel source="webhook" path="/" method="POST">...</channel>`, which the terminal doesn't print raw. Channels (research preview) are MCP servers that forward outside events to a session. To produce this event on a webhook channel listening on port 8788, open another terminal and send an HTTP POST with `curl`:

```bash
curl -X POST localhost:8788 -d "build failed on main: https://ci.example.com/run/1234"
```